# Migration note: moving between the server-side fallback betas

Server-side fallback on the Claude API retries a refused request on models given in `fallbacks`. Two beta headers accept the field: `server-side-fallback-2026-06-01` (June) and `server-side-fallback-2026-07-01` (July). Under any other `server-side-fallback` beta, `fallbacks` returns a 400 error.

| Behavior | June | July |
| --- | --- | --- |
| `"default"` routing | 400 error | Accepted |
| List of models | Accepted | Accepted |
| `thinking`, effort or task budget that the fallback model doesn't support | 400 error, so set the whole field on the entry | The model's default applies |
| An entry's `output_config` | Replaces the entire object | Merges field by field |
| `null` on an entry | Treated as not set | Unsets the value, except on `max_tokens`, where it is treated as not set |

Audit nulls first. A client library that serializes unset fields as `null` was harmless in June. In July it discards the request's effort, task budget, thinking and speed on every entry, leaving model defaults. The SDK avoids this by omitting unset fields.

Next, review structured outputs. The format normally carries over to fallback attempts. In June, an entry whose `output_config` lacks `format` clears it. In July, clearing it takes a `null` `output_config` or a `null` `format` on the entry.

Some behavior stays the same. When the request's `speed: "fast"` reaches a model that doesn't support it, both betas run the attempt at standard speed. An invalid value placed on an entry, such as `speed: "fast"` for a model without fast mode, is a 400 error. Both headers also act as fallback credit betas, so refusals include the token fields and can return a fallback credit token. That token can't be sent in a request that also has `fallbacks`.